**Comparison: four reference parts near the end of an asset-comps map**

Pipeline, Withdrawn/Failed, Gaps and Sources all come late in the competitive map that the asset-comps skill, in Anthropic's anthropics/life-sciences repository, produces for a subject drug asset. They differ in form and content.

| Part | Form | What it holds |
|---|---|---|
| Pipeline | One table, latest stage first | Drug and company; mechanism; stage; key data; timeline |
| Withdrawn/Failed | One table | Drug and company; what happened and why; lesson for the subject asset |
| Gaps | One flat list | What couldn't be found, verified or searched; anomaly flags that affect the reader |
| Sources | Numbered list | Reference-list citations and licensed records only |

Pipeline avoids repetition. A program already described earlier in the map is listed with name and stage alone. The exception is a program that shares a group row in the Main rivals table, the map's comparison of the asset with its leading competitors: its Pipeline row carries its cited figures. Sources avoids repetition too, since anything already linked inline isn't listed again, and the heading is dropped if nothing remains.

Gaps and Sources are two of only three places where bullets are allowed, the third being the "Other programs" lists. Bullets stay within one or two sentences and are never nested.

Gaps concerns facts, sources and competitors. Notes about the run itself, such as which tools or connectors were available, whether it was unattended, or what was downloaded, belong in `iteration_notes` in progress.json. Two cases are exceptions. A note that limits a stated fact becomes a clause beside that fact. A note that limits how completely competitors were searched is reported with the registries, regions or kinds of source left uncovered and what may be missing as a result.